**The example-rows rule in Claude for Manufacturing**

"Always show example rows, never only counts" is a table rule in the Claude for Manufacturing artifact style guide. Skills in the plugin are told to include two or three real rows for each finding on a page. The guide's reasoning is that a count tells someone a problem exists, while an example row tells them what the problem is. Its list of things not to do repeats the point: "Do not render a count without an example row."